Choosing how to integrate SumUp payments depends on what is being built. An in-person POS (point-of-sale) app with card readers, an embedded online checkout widget and server-side payment orchestration via API are different projects, each calling for a suitable integration path. To help developers pick the right one, a decision framework is provided by the SumUp plugin in the Claude plugin marketplace.